Returning a workspace to the organization's rate limit on the Claude API is done by sending `null` for the limiter type in question, which removes the workspace override. Sending a whole number from 0 through 9007199254740991 does the opposite and puts an override in place for that type. Both go in the `value` field of an item in the `limits` array of the beta Set Workspace Rate Limits endpoint.